A technical writer spent two days with a Claude Code cloud session reorganizing a handbook repository. He brings the session into his terminal to finish locally, scrolls up to reread the early discussion about chapter order, and finds that those exchanges are missing. Near the top sits this notice:

```
Loaded from the session's last compaction, so the messages it summarized aren't here.
```

A compaction summarizes earlier messages in a session. When a Claude Code cloud session is continued in the terminal, it can be loaded from the session's last compaction, and in that case the messages that the compaction summarized are absent. The notice explains the gap he is seeing. If a precise detail from those early messages matters for the remaining work, he can state it again in his next prompt.